Why would `age` survive while `notes` disappears, when both are optional and the input has a value for `notes`?

```json
{
  "name": "John Smith",
  "email": "john@example.com",
  "age": 35
}
```

The schema listed its `properties` as `notes`, `name`, `email`, `age`, with `"required": ["name", "email"]`. A Claude model at version 5.5 or lower, or Claude Mythos Preview, can start at `name`, which puts `notes` behind it for good while `age` is still ahead. The request counts as a success. This is how property ordering works in structured outputs on those models.